The firewall ticket at a marine-insurance quoting service asks a fair question: the old link from Claude to the pricing engine runs on a host that was never added to the company's approved address list, so why add the new host?

The two installs use different tokens. In Claude Enterprise, the organization's IP allowlist doesn't limit where a research preview MCP tunnel's token works, which is why the old host never needed an entry. The allowlist does apply to connect tokens, which appear in the **Connect tokens** section of a tunnel's page for release 3.0.0 or later.

Any tunnel install that uses a connect token therefore needs an entry in the allowlist. The team treats this as a check to make before migrating from the research preview, and adds the entry for the new install.